Ramp CTO Rahul Sengottuvelu told Boris Cherny on Office Hours that when the model or its harness falls short, Ramp tries to respond by giving the model more tools, more context and more agency. The goal is to treat agents almost like a coworker, someone who can be asked to go figure out an exception that keeps popping up or an issue a customer is complaining about. Holding that simple goal, he said, is what lets Ramp work out what access the model needs in order to do these things.